**The non-lawyer gate in the launch-review skill**

The launch-review skill of Anthropic's product-legal plugin (claude-for-legal repository) places a gate in front of launch clearances. Before emitting "Clear to ship" or "Ship with conditions", Claude is told to read `## Who's using this` in the plugin's CLAUDE.md config. If the Role is Non-lawyer, it asks whether the user has reviewed the launch with an attorney, and it does not proceed to either call without an explicit yes. "Blocked pending X" and "Needs escalation" do not require the gate, because they are review calls, not clearances.